One question decides whether a user profile needs editing when a Claude Platform company stops giving a customer zero data retention (ZDR): does this customer also get Enterprise Frontier Safeguards through the company? Either way, the company ends ZDR by no longer sending that customer's requests with it. A yes means the profile keeps its eligibility mark. Only a no allows the company to remove the mark, which is the `efs_edc_20261119` key in the profile's `policy_attestations`.